How many requests in a Claude API Message Batch are still running, and how many worked or failed? The Anthropic Python SDK answers both questions from the retrieved batch object. A polling loop can print the in-progress number on each pass and report the success and error totals at the end, all from `request_counts`. The example assumes an `anthropic.Anthropic()` client and an existing `message_batch`.

```python
import time

while True:
    batch = client.messages.batches.retrieve(message_batch.id)
    if batch.processing_status == "ended":
        break
    print(f"processing: {batch.request_counts.processing}")
    time.sleep(60)

print(f"Succeeded: {batch.request_counts.succeeded}")
print(f"Errored: {batch.request_counts.errored}")
```